A scheduled wakeup could be lost silently if the Claude Code background session waiting for it was restarted or shut down. To prevent this, Claude Code 2.1.290 keeps such sessions, the ones waiting on `/loop`, running during updates and when memory is low. The release also removed a delay: `/model`, `/effort` and `/rename` used to take effect on a busy background session only at the end of its turn. They now take effect immediately and ask for no confirmation when they are sent from `claude agents`.